The only engineer at a small veterinary clinic chain is asked to add appointment reminders. Some pet owners prefer a text, others a chat app or an email, and the front desk also wants software that can place calls and answer them, perhaps with an automated voice on the line. He wonders whether one toolkit in Claude Code can help with all of it.

According to its listing on the Claude plugin marketplace, the Twilio plugin for Claude Code supports this range. For messages, it names four channels: SMS, WhatsApp, RCS and Twilio Email. For the telephone, it supports both making and receiving calls. The listing also says developers can use it to build voice AI agents. The engineer can find the plugin at claude.com/marketplace/plugins/twilio-developer-kit, where it is described as including Twilio's skills and the Twilio docs MCP server.